**Q: Does every single chart in an initiating-coverage report need a citation saying where its data came from? I assumed so, but wanted to confirm before I add them to 25 figures.**

That's right. The formatting checklist for Task 4 (Chart Generation) of the initiating-coverage equity research skill in anthropics/financial-services asks for a source citation on every chart. The same checklist calls for consistent styling across all charts, sequential figure numbering, clear titles and captions, and a professional appearance. The success criteria for Task 4 add a related condition: the charts must be accurate and auditable back to their underlying data, meaning the financial model or the valuation. So each of your 25 figures needs a citation, a figure number and a clear title.